A drone-photography service moves its image-processing agent onto its own cluster and assumes the container will arrive as locked down as the hosted one. It won't. In Claude Managed Agents (beta), Anthropic handles container lifecycle, hardening and networking for `cloud` environments, but with `self_hosted` all three fall to the developer.

```python
environment = client.beta.environments.create(
    name="self-hosted", config={"type": "self_hosted"}
)
```

That Python config has no networking sub-fields. The service should run the container non-root, with a read-only rootfs and dropped capabilities, and set its VPC or firewall rules, because sandbox egress is whatever those allow. The firewall doesn't govern `web_search` and `web_fetch`, which run on Anthropic's servers in both environment types. Turn them off, or restrict them per tool with `allowed_domains` / `blocked_domains`.